Having built a working poller for Anthropic's flagged cases, a developer at an e-commerce search company copies it to collect Anthropic's messages too, and finds no update time to track.

Those messages are Safety Notices, and in the Safety Cases API (beta, part of the Compliance API on Claude Platform) they are polled differently. A Safety Notice never changes, and it has no `updated_at` or `order_by`. The poller calls `GET /v1/compliance/review/notices` with `created_at[gte]` and `order=asc`, and it stores the largest `created_at` it has read for the next run:

```
GET /v1/compliance/review/notices?created_at[gte]=2026-11-27T18:00:00Z&order=asc
```

Results can repeat, so the job matches each Safety Notice by `id` before storing it or alerting anyone. It also reads every page, sending `next_page` as `page` until `next_page` is `null`.